A price-comparison bot looks up products on the web, and its scheduler needs only the limit on searches. Today it fetches every limit the company has and discards most of them with an `if` statement.

The Rate Limits API on Claude Platform can do that filtering. Both list endpoints, the organization one and the workspace one, accept an optional `group_type` query parameter that restricts the response to a single category. In Python, with an Admin API key in `ANTHROPIC_API_KEY`:

```python
client = anthropic.Anthropic()

for entry in client.organization.rate_limits.list(group_type="web_search"):
    for limit in entry.limits:
        print(f"{limit.type}: {limit.value}")
```

Six values are valid: `model_group`, `batch`, `token_count`, `files`, `skills`, and `web_search`. Three of them, `token_count`, `files`, and `skills`, return an empty `data` list, because neither endpoint returns limits for the Token Counting API, the Files API, or the Skills API.